**Finance wants goals for our Claude ticket routing project. What gains in output and cost are reasonable to aim for?**

Set one goal for agent productivity and one for cost per ticket. Agent productivity looks at how many tickets your support agents handle effectively once the routing solution is in place. Track tickets resolved per agent per day or per hour, and aim for a 10–20 percent improvement after the new system is implemented. Cost per ticket is the average cost of resolving each support ticket, which efficient routing should lower over time. Benchmarks vary widely, but many organizations aim for a 10–15 percent reduction after adopting improved routing. Neither metric depends on using an LLM.